**Where Claude's hosted browser traffic comes from**

To find out which IP addresses Claude's hosted browser connects from, look beyond the fixed outbound ranges that Anthropic uses for traffic such as MCP tool calls. The browser's addresses are published separately and are subject to change over time. They appear at https://claude.com/.well-known/sail, listed under the name `Claude-Agent`.